**Why would a reviewer on the Anthropic Terraform provider ask me to move my new check out of a validator and into `ModifyPlan`?**

Because REVIEW.md in anthropics/terraform-provider-anthropic allows an error moved from apply to plan only if it is raised solely on a plan that would send the failing request. Terraform validates configuration in more situations than that. It validates an imported resource whose block leaves the argument or nested block out, it validates under `plan -generate-config-out` and `plan -destroy`, and a value can be unknown at plan time. All of those must keep working as they do on the base branch, which review treats as released. Meeting that bar can mean raising the error from `ModifyPlan`, where the planned action is known, rather than from a validator.